The `tool_addition` block announces a late-arriving tool in a Claude API conversation while keeping preserved thinking intact. It goes inside an appended `role: "system"` message. The tool's definition is appended to `tools` with `defer_loading: true`, which is safe as long as the tool is unreferenced. Never append a regular tool, because that changes the tool set that earlier `thinking` blocks were produced under. Models that don't accept mid-conversation system messages, Claude Sonnet 5 for example, don't accept `tool_addition` either.